A developer who wants Claude's help on a coding project while working at the command line needs an assistant that runs in the terminal itself. There it can read and edit the project's files and run commands as part of the conversation. Anthropic's product for this is Claude Code, a coding assistant that is based in the terminal and is launched with the `claude` command.